**Suppressions, casts and private members in `@anthropic-ai/sdk`**

A type-check suppression that fails once it stops being needed is the reason contributors to the Anthropic SDK for TypeScript write `@ts-expect-error`, with a reason, instead of `@ts-ignore` in cases where the checker is mistaken. Related preferences are `unknown` over `any` for return types, `#name` over the TypeScript `private` keyword, and the discriminator over a structural cast for narrowing a union. Casts with `as never` or `as unknown as` are reserved for absolute necessity. These rules come from the style notes in the repository's CLAUDE.md.